Every day for weeks, a developer has tested her garden-planning assistant against the Claude API using the browser login from Anthropic's `ant` CLI. This morning authentication fails although she changed nothing. She assumes daily use keeps a login alive, so she starts digging through network settings.

That assumption doesn't hold. `ant auth login` stores tokens in a profile, a saved login on disk, and the refresh tokens used to renew access eventually hard-expire. Their lifetime doesn't slide with use, so a busy profile expires too. When a previously working profile starts failing authentication, logging in again comes before any other debugging:

```sh
ant auth login
```

For a named profile, she logs in under that name, as in `ant auth login --profile garden`. Should the failure remain, `ant auth status` shows which credential source and profile are in use.